`anthropic-messages` is the gateway format for cases that the default provider doesn't cover on a self-hosted Claude Managed Agents server. Both options serve a model gateway (a service you run for the server's model calls) that accepts the same requests as the Claude API. Set `inference.provider` to `gateway` and `inference.gateway.format` to `anthropic-messages` when that gateway takes short-lived tokens, expects its credential in another header, or has its own model IDs. If it takes one long-lived credential and none of those cases apply, keep the default provider, `anthropic`.